**Q: What should I tell Claude when I want a talk made from my paper? Is "make slides from this" enough?**

That request leaves out the information that shapes the talk. In Claude.ai, start by describing the presentation context: how many minutes you have, who will be listening, and how many people share the speaking time. After that, ask Claude to extract the key findings and to create structured presentation materials from the research paper and any supporting data. A short version might read: "We have ten minutes, two speakers, and an audience of first-year students. Pull out the key findings from the attached paper and data, then draft a slide outline and speaker notes."